Raising effort to `max` was the first thing a sports-analytics developer tried when Claude Sonnet 5.5 misread crowded player-performance charts. Effort controls how much the model thinks, so the bill climbed, and she wondered whether a cheaper route existed.

For charts, image tools do more than extra effort. Give Claude Sonnet 5.5 a way to crop, zoom, or run code on the image. In testing, the model with such tools at `high` effort read charts more accurately than it did without tools at `max` effort, at a fraction of the cost. She can add a crop tool and return to `high`, the default on the Claude API. The crop tool recipe at https://platform.claude.com/cookbook/multimodal-crop-tool has a working tool definition. Technical drawings follow a different pattern: tools help there only from `high` up, and most at `xhigh` and `max`.